**Decision guide: is a Claude artifact that calls Claude right for your idea?**

An artifact is something Claude makes for you that opens beside the conversation and can be shared. An artifact can also call Claude directly, which turns it into a small app.

*Does the idea need responses that adapt to what people enter?* Such artifacts let people ask questions, generate content, get coaching, play games, and solve problems, with Claude adjusting to their input.

*Do you want to avoid writing and hosting code?* You describe what you want, Claude writes the code, and the app runs on Anthropic's infrastructure. No API keys are required.

*Will your audience sign in to Claude?* People using the artifact sign in with their Claude account, and each interacts with their own instance.

*Is the audience size a cost worry?* Sharing is free for you at 10 users or at 10,000, since usage counts against each person's own plan limits rather than yours. On Team and Enterprise plans, people in your organization can use what you share without adding cost for you.

*Do you want control over whether an artifact calls Claude?* The control depends on the artifact's type. A new artifact asks for your permission the first time it wants to use Claude. Legacy artifacts, those made in a chat before September 16, 2026, follow a setting instead: go to Settings > Capabilities and turn off AI-powered artifacts, which the updated Settings layout calls "Artifacts that use Claude."